**What JSON comes back for a bad `file_id`?**

*Writing a test fixture for the Claude Files API. Need the exact error body.*

The status is 404, and the body looks like this:

```json
{
  "type": "error",
  "error": {
    "type": "not_found_error",
    "message": "File `file_011CNha8iCJcU1wXNR6q4V8w` not found."
  },
  "request_id": "req_011CQFYcrRp7mCHLDsAYT8Qt"
}
```

The top-level `type` is `"error"`, the nested `error` object has type `"not_found_error"` and a message naming the file, and the response includes a `request_id`. This file-not-found error covers two situations: the `file_id` doesn't exist, or the caller has no access to it. Files are scoped to the workspace they were uploaded in, so your fixture should cover both a nonexistent ID and an ID that the caller cannot reach.